**Q: We have a BAA with our cloud provider, so sending PHI through EFS on Google Cloud should be fine, right?**

No. Enterprise Frontier Safeguards (EFS, in beta) on Claude models on Google Cloud (Google managed) must not be used for traffic that includes protected health information (PHI). A Business Associate Agreement (BAA) with your cloud provider doesn't change that rule.

A second condition concerns a different agreement. If your company has a BAA with Anthropic, EFS is not currently available for your organization on this platform. Check which agreements you hold before setting up as a platform that offers EFS to its customers, and keep any traffic containing PHI away from EFS.